**Doesn't a missing `./` on a plugin's source path show up as "Invalid input"? That's what I remember.**

It did before Claude Code v2.1.285. From that version on, `claude plugin validate` prints `Invalid string: must start with "./"` for a relative `source` in a `marketplace.json` plugin entry that lacks the prefix, except `"."` or a bare name under `metadata.pluginRoot`. Change `plugins/lint` to `./plugins/lint`.

`plugins.i.source: Invalid input` remains the Error for a `source` that fits no source type, such as `github` without `repo`.

A relative path that uses `..` to escape the marketplace root, the directory containing `.claude-plugin/`, is another Error: `Path contains "..": <path>`. Symlinks are treated more lightly. A local source that is or traverses one gets the Warning `Local source "x" is or traverses a symlink, so <path> was not read`.